**Sign Out User**

Sign Out User is an endpoint in the Claude API beta reference that signs an organization member out of Claude everywhere. The person stays a member of the organization afterward.

```
POST /v1/organizations/users/{user_id}/sign_out
```

Its reach goes beyond the organization making the call. The member's sign-in sessions end and their trusted devices are removed wherever they use Claude, and that includes other organizations they belong to and individual plans.